When a new deal begins, a user of the M&A module in Anthropic's Corporate Counsel Plugin can run setup for that deal specifically. This per-deal setup is limited to the M&A module and is invoked by adding `--new-deal` to the setup interview:

```
/corporate-legal:cold-start-interview --new-deal
```

To name a module, the interview command takes a second option, `--module [m&a | board | public | entities]`.